**Worked example: highlighting favorite variations**

Suppose a user has received a generative piece made with Anthropic's algorithmic-art skill (from the anthropics/skills repository) and has been clicking through it. The artifact already includes previous, next and random buttons for its seed, the number that determines which variation of the art appears. These come by default, so the user has been browsing variations without needing multiple files.

Now the user says they want particular variations called out. For this case the skill gives Claude two tools.

The first is seed presets: buttons that jump straight to chosen seeds. The skill's own examples of such labels are "Variation 1: Seed 42" and "Variation 2: Seed 127".

The second is a "Gallery Mode", which displays thumbnails of several seeds next to one another so they can be seen side by side.

Both additions go into the same single artifact. Claude does not export one file per variation. This keeps the usual ways of using the piece intact. In claude.ai it still shows up as an interactive artifact that runs instantly. Saved locally, it still opens in any browser with no server. And when the user wants a friend to see the highlighted seeds, sending that one HTML file is enough, since it is completely self-contained.

The skill frames the relationship between these variations as prints pulled from one plate. Seed 42 and seed 127 run through an identical algorithm, and each brings out a different facet of what that algorithm can do. The presets mark a few results, while the interactive controls leave the rest of the seed space open for users to find favorites of their own.